A verdict can take into account what was said, which model the request is for, and which product and app it came through. The conversation up to the current model call is the `messages` array. The public model identifier, such as `"claude-sonnet-4-5"`, is `model`, which can be null. The origin is `source`, pairing an `application` like `"claude-ai"` (the Claude product) with a `client` like `"web"` (the kind of app). Anthropic delivers them to an AI security server in the prompt frame of Inference hooks, a Claude Enterprise-only feature.